**Establishing a pattern or covering several scenarios in a Claude prompt**

Sometimes a prompt for Claude only has to establish a pattern, and one sample input with its desired output is included for that purpose. This single-example approach is called one-shot prompting. At other times the prompt has to cover different scenarios, so several input/output pairs are included, for instance a sincere tweet and a sarcastic one in a sentiment task. The name for the approach with multiple examples is multi-shot prompting.